Nadia maintains a monorepo full of symlinks and runs several Claude Code tasks side by side, each in its own worktree. She worries that a link might lead one task's edit back into the main copy that everyone shares, and she has been reviewing diffs there by hand.

Claude Code's worktree-isolation guard covers this case. It inspects writes and the working directories of commands in every session isolated in a worktree, whether interactive or background, and in worktree-isolated subagents as well. The guard first resolves symlinks, then checks that the operation doesn't reach the shared checkout. When it can't resolve a path to one verifiable location, it blocks the operation instead of letting it land there.

Nadia needs v2.1.217 or later for this. Earlier versions compared path spellings without resolving symlinks, so a linked write could reach the shared checkout.